A literature-review service for research labs was tuned on Claude Opus 4.6, and its developer would rather not retest every prompt on a newer version. A lab now asks to keep its safety data in its own bucket. Does that force an upgrade?

On the Claude API or Claude Models on Google Cloud (Anthropic managed), it does not. The matching feature is Enterprise Frontier Safeguards (EFS) for customer traffic, in beta on the Messages API. On those two platforms it supports seven Opus models: Claude Opus 5.6, Claude Opus 5.5, Claude Opus 5, Claude Opus 4.8, Claude Opus 4.7, Claude Opus 4.6 and Claude Opus 4.5.

The service can stay on `claude-opus-4-6` and later move to another listed version, such as `claude-opus-5-6`. The company needs Anthropic's approval to offer EFS, and a customer that holds its own bucket and key must be eligible.